**Server settings and handing work to other agents**

Before moving an application in which one agent hands work to other agents onto a self-hosted Claude Managed Agents server, look at how that server is configured. Part of multiagent orchestration can be restricted by the server's own settings, or switched off completely. The part under that control is dynamic workflows. If someone else runs the server, its settings are what determine whether dynamic workflows are limited or disabled for your agents.